**Why re-pausing agents isn't the end of the cleanup**

A session you deleted after the backup is back, and a key you revoked after the backup needs revoking a second time. Such leftovers remain in a restored self-hosted Claude Managed Agents database even when the agents have been re-paused. The follow-up work has four parts: sessions deleted earlier are deleted once more, sessions that ended later than the backup are archived, later changes like key revocations are redone, and every forced stop is carried out again.